A procurement director sees a neatly filled spreadsheet of vendor contract terms and asks the company's lawyer whether anyone still needs to open the contracts themselves. According to the tool that produced the grid, someone does.

The `tabular-review` skill in the `corporate-legal` plugin, from Anthropic's `anthropics/claude-for-legal` repository, states that it is not a replacement for a human reading the document. It describes each cell it produces as a "lead that needs verification", not a finding. In the skill's words, "The output is designed to make verification fast, not to skip it." Each cell is traceable to the exact words in the underlying document, so the lawyer can go to the cited passage and check the answer before anyone relies on it.